An organization-level effort cap in Claude Enterprise is the highest effort level (computation per response) that any member can select on a model, and the highest that any custom role can allow. To set it, open Organization settings > Models, find the model under Model access, choose the maximum in the effort level dropdown, and click "Save." Any custom role whose cap for that model sits above the new organization cap has its cap lowered to match.